# Worked example: a scheduling app adds Sign in with Claude

Priya builds a scheduling app and wants people to be able to join with their Claude account. She uses Sign in with Claude, which is in beta, and she holds the Admin role in a Claude Console organization that is not managed through a cloud provider.

Her first stop is the Claude Console, where she creates an OAuth app. Under What the app can do, she picks "Sign in with Claude for individuals," and she accepts the terms once she is prompted. Next she adds the app's redirect URIs and sets up client authentication. In her own product, she places a sign-in button on the login page.

Before inviting test users, she walks through two situations with a colleague, Marco.

Marco first asks what happens to someone who joined through Claude and later can't get in. Priya's existing help flow assumes a password, but people who sign up with Claude have no password with her app. She adds a separate way for them to recover their account.

His second question concerns a cleanup job in her plan, which was meant to run when Anthropic reported that a person had unlinked the app or deleted their Claude account. Developers should not rely on Anthropic to send notice of either change, so Priya redesigns that part to work without one.

With both gaps closed, she begins testing, keeping to the limit of 10 test users.